`mcp_connection_failed_error` is what existing Claude Managed Agents (beta) sessions report after their organization turns off the MCP connector in the Claude Console. The sessions are not ended; they continue without the tools from their Model Context Protocol (MCP) servers. The error is emitted at the start of each turn, once for every MCP server. Amazon Bedrock does not have this Console setting.